**Everything on `api.anthropic.com` falls under Access Transparency, correct? We use batch jobs and file uploads heavily.**

No, the hostname doesn't settle it. Access Transparency, which writes `anthropic_access` events to the Compliance API Activity Feed when Anthropic personnel view covered content, excludes the Message Batches API and the Files API even though both are served from `api.anthropic.com`. Zero data retention (ZDR) leaves out the same two APIs. The Playground in the Claude Console is also outside coverage.

For your setup, this means an absence of `anthropic_access` events says nothing about content in those batch jobs, uploaded files, or Playground sessions.